A technique that names a model, within Anthropic's prompting best practices, should be treated as measured on that model. To use it with a different Claude model, first test it against your own evaluations. Techniques that mention no particular model need no such qualification: they apply to current Claude models, including Claude 4.6 and later models and Claude Haiku 4.5.